**`created_at` and `title` in Claude API artifact metadata**

`created_at` and `title` are response fields of the Claude API compliance endpoint `GET /v1/compliance/apps/artifacts/{artifact_version_id}`. `created_at` is a string in date-time format, such as `2019-12-27T18:11:19.117Z`, and it records when the artifact version was created. `title` holds the artifact's title, and its type is string or null, so a response can carry null in place of a title.